**Matching finished results to their calls after a wait**

To deliver a finished tool result after the model has waited, a developer using the Claude beta Messages API sends it as a `tool_result` labeled with the `tool_use_id` of the call that produced it. The same request also holds one more `tool_result`, which answers the `wait` call itself. With two results ready, for instance, the request carries three `tool_result` blocks. These steps complete a call to the wait tool, `BetaWaitTool20261101`.